A returning user could still have an old smart reports scope saved in a Claude Enterprise organization whose identity provider removes members through SCIM. Normally, leaving the organization ends a person's ability to run reports and usually clears their delegated scope (the groups, departments, or cost centers assigned to them) in the same step. To keep a stale scope from surviving a SCIM removal, take the person off the delegate list before the identity provider removes them, using **Manage access** on the smart reports page.